# Handoff checklist for the tester of a connector's Claude sign-up

You are taking over testing of sign-up with Claude from our connector, a beta feature whose behavior can change. Confirm each item before you start.

- [ ] **A test server exists.** It must be a copy of both the connector and its authorization server, and our listing must not use it.
- [ ] **The test server has its own OAuth app.** Create a separate app in the Claude Console with the same client type as the real app, and configure it the same way.
- [ ] **The test app's redirect URI points to the test server.** Add it on the test app's **Settings** tab and click **Save changes**. Don't add it to the live app: there, a new redirect URI can trigger a review that can limit sign-in to test users.
- [ ] **The test server holds the test app's client ID**, not the client ID of the real app.
- [ ] **You have left the test app unpublished, or know why you haven't.** Publishing isn't needed for it.
- [ ] **You have read the Who can link setting** on the **Settings** tab. If it says **Test users only**, add the test users. If it says **Limited to your organization**, the way forward is to open the app to other people. Opening it can keep members who aren't test users from signing in until Anthropic gives approval.
- [ ] **The right person is available.** Testing and review need a Console Admin who also manages our listing on claude.ai, with the same Claude account in both places.